A university's systems administrator tries to take a department head out of a group through a script and gets HTTP 400 back. Her error handler treats every 400 alike, so she cannot say which problem occurred.

The call is the Claude API's Remove RBAC Group Member endpoint, `DELETE /v1/organizations/rbac_groups/{rbac_group_id}/members/{user_id}`, in the RBAC Groups API for Claude Enterprise organizations only. Two of its specific error codes share status 400: `rbac_group_grants_owner_access` and `rbac_group_owner_access_unconfirmed`. The status alone cannot separate them, so her handler should read `error.details.error_code` in the response body and record the exact string found there. A third code, `sandbox_egress_restricted`, comes with status 403. General HTTP errors of the Claude API are possible on this endpoint too.